Every conversation in a nonprofit grant-writing app begins with the same pasted block: the organization's budget-narrative rules, followed by instructions for producing a Word file. The developer wants the agent to carry both kinds of know-how permanently.

Claude Managed Agents handles this with skills, which are reusable, filesystem-based resources that load on demand when relevant to a task. Skills are attached to the agent definition, through the `skills` array passed to `agents.create()`. A single array can hold pre-built Anthropic skills alongside custom skills that the organization created with the Skills API. Agent creation uses the `managed-agents-2026-04-01` beta, and the SDK call is `client.beta.agents.create`. In Python:

```python
agent = client.beta.agents.create(
    name="Grant Writer",
    model="claude-opus-5-6",
    system="You draft grant applications.",
    skills=[
        {"type": "anthropic", "skill_id": "docx"},
        {"type": "custom", "skill_id": "skill_abc123"},
    ]
)
```

The first entry supplies Word handling, and the second supplies the budget-narrative rules.